`description` is a frontmatter field of a Claude Code plugin slash command, meaning that it sits in the settings block between the `---` lines at the top of the command file. It holds the short description shown in /help, according to the reference in example-plugin's `example-command.md` in anthropics/claude-plugins-official. That file gives its own command the following value:

```yaml
description: An example slash command that demonstrates command frontmatter options (legacy format)
```